A graduate student has inherited a project from someone who left the lab. The history is scattered through Benchling: some in notebook entries, some in written procedures, some in study results. Before linking anything to Claude, he wants to know which of these materials Claude would be able to read.

The Benchling connector covers all three. After it is connected, Claude can access the user's electronic lab notebooks, experimental protocols, and study data. That range lets Claude draw on several entries and sources when it builds one answer.

He connects it in Claude from Customize → Connectors and signs in with his Benchling account; as a remote connector, it works in Claude on the web. Then he names the studies he inherited and asks Claude to summarize their designs and link the notebook entries and sources.